**Telling apart the records of a Claude Code token mint**

Token mint events from the Claude Code agent proxy are not all the same kind of record. In Anthropic's Compliance API feed, an event of type `ccr_agent_proxy_anthropic_oidc_token_minted` can be labelled `"broker_report"`, `"proxy_record"` or `"direct"`. Older events, published before any such label was recorded, read `"unspecified"`, so a consumer of the feed should expect that value too. The field holding this label, and therefore the one to check when deciding which record of an issuance is at hand, is `issuance_path`.